# Workforce Identity sign-in and token lifetime in Claude Desktop

A Workforce Identity sign-in token lasts for the workforce pool's session duration in Google Cloud, 1 hour by default. As with single sign-on or any other in-app sign-in, only the identity provider or cloud provider that issues the token can extend its lifetime. Claude Desktop obtains a new token when the current one is about to expire or has been refused. For long turns in SSH remote sessions, a longer lifetime lowers the chance that a turn begins on a nearly expired token without eliminating it.